The Console page of a Claude OpenTelemetry destination (an OTLP endpoint that receives Claude API spans) opens from the OpenTelemetry settings page while the **Workspace** filter shows **All**. There you can edit settings and click **Save**, click **Disable** or **Enable**, or pick **Delete** in the **More actions** menu. Deliveries stop within about a minute of disabling or deleting. A new host in the **OTLP endpoint URL** requires entering the header values again, and any **Traces endpoint URL** must get the same new host or be cleared.